A mobile developer is frustrated because a health records server sends failures in three formats: plain text, HTML and ad hoc JSON. The backend lead, Kwame, wants one shape for every failure.

FHIR has a resource for this, called OperationOutcome, and the fhir-developer skill in Anthropic's Claude for Healthcare plugin says to use it for all error responses. The body sets `"resourceType": "OperationOutcome"` and holds an `issue` array. Each entry in the array carries three fields: `severity`, `code` and `diagnostics`. The skill's example reports a missing patient with severity `error` and code `not-found`:

```json
{
  "resourceType": "OperationOutcome",
  "issue": [{"severity": "error", "code": "not-found", "diagnostics": "Patient/123 not found"}]
}
```

Kwame routes every error path through one helper that builds this structure, so the mobile app can read `issue` whatever went wrong.